**Worked example: a clinic setup with thin materials**

Suppose a professor runs the cold-start-interview skill from the legal-clinic plugin in Anthropic's claude-for-legal repository and shares only four documents. None of them is a clinic handbook or a set of local court rules.

Because fewer than 10 materials were shared, the practice profile, which is the clinic's configuration, gets a LIMITED DATA note at the top. After writing it, Claude is told to point out each missing item. For the handbook, the scripted message is: "`/ramp` will be thin until you upload a handbook — it'll cover the commands but not your clinic's specific procedures." `/ramp` is the skill that onboards students. For the court rules, the message is: "`/draft` will use state defaults for formatting — upload local rules when you have them."

The LIMITED DATA flag adds another step. Claude is to say that downstream skills will be generic until more materials are added, and then to name two specifics. In this case the biggest gap could be the handbook, since `/ramp` covers commands only without it. The biggest easy win could be uploading two or three motions the clinic recently filed, which makes `/draft` sharper on its formatting conventions.

Later the professor collects the handbook, the local rules and several motions, and runs a full re-interview:

```
/legal-clinic:cold-start-interview --redo
```

Had only one part needed revisiting, `/cold-start-interview --redo <section>` would have re-interviewed that part alone. A small correction could go straight into the plain text file at `~/.claude/plugins/config/claude-for-legal/legal-clinic/CLAUDE.md`. To see what is currently connected, the professor would run `/legal-clinic:cold-start-interview --check-integrations`.